**Q: How do I get a Managed Agents session on Claude Platform on AWS using my AWS credentials?**

Call the beta Get Session route on the regional AWS host and let curl sign the request with AWS SigV4:

```bash
curl https://aws-external-anthropic.$AWS_REGION.api.aws/v1/sessions/$SESSION_ID \
    -H 'anthropic-version: 2026-10-21' \
    -H 'anthropic-beta: managed-agents-2026-04-01' \
    --aws-sigv4 "aws:amz:$AWS_REGION:aws-external-anthropic" \
    --user "$AWS_ACCESS_KEY_ID:$AWS_SECRET_ACCESS_KEY" \
    -H "x-amz-security-token: $AWS_SESSION_TOKEN" \
    -H "anthropic-workspace-id: $ANTHROPIC_AWS_WORKSPACE_ID"
```

The region appears twice, once in the hostname and once in the `--aws-sigv4` value. Your access key ID and secret access key are joined by a colon in `--user`, the AWS session token goes in `x-amz-security-token`, and the workspace is named through the `anthropic-workspace-id` header.